**Q: Fast mode works header-free on Claude Opus 5.5 in my tests. Can I assume Claude Opus 5 behaves the same, given the similar name?**

Treat them separately. On October 15, 2026, fast mode left research preview for Claude Opus 5.5 only. From then on that model needed no access request and no `fast-mode-2026-02-01` beta header, and requests that still send the header keep working.

Fast mode for Claude Opus 5 and for Claude Opus 4.8 remained in research preview, so fast mode requests to those two models still had to carry `fast-mode-2026-02-01`. If one code path serves all three models, leaving the header in place covers them, since Claude Opus 5.5 accepts it.